**Four questions developers ask before adopting programmatic tool calling**

*What changes compared with ordinary tool use on the Claude API?*
The caller changes. With programmatic tool calling, Claude writes code, that code runs in a code execution container, and the code invokes your tools. A separate trip through the model is no longer needed for each call. Workflows that use many tools finish with less latency, and they consume fewer tokens because Claude's code can filter or process data before any of it enters the context window.

*Does Claude read every result my tools return?*
No. Results returned while the code is running stay out of Claude's context window. Claude is given the final output after all code execution has completed, and it continues from there.

*Is there measured evidence that this helps?*
Yes, on agentic search. BrowseComp and DeepSearchQA are benchmarks that test multistep web research and complex information retrieval. When programmatic tool calling was added on top of basic search tools, performance on them rose by an average of 11 percent and input tokens fell by 24 percent.

*What does the feature depend on?*
It depends on the code execution tool, and the tool version must be `code_execution_20260120` or later. The model must also support the feature. Claude Haiku 4.5, for example, accepts those tool versions but does not support programmatic tool calling. The dependency on containers also sets the retention terms: programmatic tool calling is not eligible for zero data retention (ZDR), and data is retained for up to 30 days.